**OpenSSH absent or failing to start under Claude Desktop**

Some hosts need the device's OpenSSH client, and two device problems can leave Claude Desktop on its built-in SSH client instead. If OpenSSH failed to start earlier in the current run of the app, the card reads "Quit and reopen Claude; if this comes back, ask your IT team to let Claude use the system OpenSSH client". If no usable OpenSSH client was found at all, it reads "Ask your IT team to install Microsoft OpenSSH 9.4 or newer, then quit and reopen Claude".